A QA engineer at a real-estate listing service needs a mock reply for the step that registers a new agent with Anthropic, so that her tests run offline. She wants realistic values for a freshly registered customer.

The step calls Create User Profile on the Claude API, `POST /v1/user_profiles`. In the reference example response, the new profile carries these values:

```json
"created_at": "2026-03-15T10:00:00Z",
"enforcement_actions": [],
"enforcement_status": "unrestricted",
"updated_at": "2026-03-15T10:00:00Z"
```

The enforcement status reads `unrestricted`, the list of enforcement actions is an empty array, and the two timestamps are identical. She copies them into her fixture. Her tests should not use `updated_at` to detect status changes. It normally also updates shortly after Anthropic gives or withdraws an approval, but other changes to reported statuses do not always update it, so code should read the status itself.